**Headers and sample behind the Zoom plugin's Linux command channel example**

`CommandHandler.h`, the header file in the partner-built Zoom plugin's Linux command channel example (Anthropic's knowledge-work-plugins repository), includes two Zoom Video SDK headers and GLib's `glib.h`, alongside standard library headers, and then applies the `USING_ZOOM_VIDEO_SDK_NAMESPACE` macro. The example points to Zoom's videosdk-linux-raw-recording-sample repository on GitHub as its official sample.

```cpp
#include "zoom_video_sdk_api.h"
#include "zoom_video_sdk_interface.h"
#include <glib.h>
#include <string>
#include <functional>

USING_ZOOM_VIDEO_SDK_NAMESPACE
```